**How to pick the per-case columns when building an eval with `/claude-api build-eval`**

This procedure applies when you build an eval (inputs, a runner that sends each input through the app, and a grader) for an app built on the Claude API. Do it before you settle on a grading method.

1. **Review what the runner can log.** Output quality is the main score, but the runner can also capture side-channel metrics, meaning measurements taken on each case alongside that score. The menu is output length in words or tokens, the number of tool calls, whether the model refused, whether it hit `max_tokens`, format adherence for structured output, cost, and latency.
2. **Match the menu to the flow.** A research agent that calls a search tool may care about tool-call count, and an extractor that emits JSON cares about format adherence. The useful set depends on the product flow being measured.
3. **Write down hard ceilings.** Some metrics carry a firm product limit, for example "must answer in under 10 s". Identify those limits now.
4. **Confirm the selection.** The metrics you pick are stored as `perf_fields` in `_state.json`. Each one becomes a column in the report's full viewer and in the status table of hillclimb, the process of improving the app over several rounds against the eval. Metrics you leave unpicked are not shown.

The selection governs display only. The runner saves `model` and `usage` for every case no matter what `perf_fields` contains, so a team that skips cost at the start can add `cost_usd` afterwards.